**Giving Claude direct access to SNOMED CT concepts**

Searching for a clinical concept in SNOMED CT, validating it, or expanding it are three jobs that Claude can carry out against SNOMED International's terminology server. The access is direct, and it comes through a connector that users add to Claude. On the Claude marketplace, that connector appears under the name SNOMED CT Terminology.